**A turned-off model still appears for one group**

Gabriel turned off a model for his whole company, yet the data science team can still pick it in Claude Desktop 3P. That team's permission policy, its group-specific settings in the Enterprise Admin Console, has its own connection to a different provider.

The organization-wide **Disabled models** list does apply to a policy with its own connection. It works by matching model IDs, though. For each model in that policy that should be off, an entry of the list has to match its model ID. Otherwise, the group can still use the model. Gabriel compares the model ID in the policy with the list's entries and makes sure that one matches.

A policy can also turn off more models in Claude Desktop for its group. It can't do the reverse and remove an entry from the organization-wide **Disabled models** list.